# Worked example: a test case for the Acme support bot

The Claude Cookbook's Python recipe for synthetic test data, configured with `claude-sonnet-5-5` on the Claude API, tests a template for an Acme Corporation customer support bot. That template places an FAQ inside `<documents>{{DOCUMENTS}}</documents>` and the customer's message inside `<question>{{QUESTION}}</question>`, then asks for an answer that uses details from the policies.

**The plan.** Claude's reply opens with `<planning>` tags, where it summarizes the template's goal and asks, per variable, who would supply the value in production and what length, format and tone would be realistic. In the sample run it planned `DOCUMENTS` as company-supplied policy text of several hundred words, and `QUESTION` as a casual customer message of one to a few sentences. It also decided that the question should draw on more than one policy section and contain a wrinkle, to reveal whether the bot reads carefully or merely matches keywords.

**The values.** Each one is pulled from the reply text `result`, looking only from the `<variables>` tag onward:

```python
var_match = re.search(f"<{var}>(.*?)</{var}>", result[result.index("<variables>") :], re.DOTALL)
if var_match:
    extracted_variables[var] = var_match.group(1).strip()
```

`DOCUMENTS` held five policy sections: returns and refunds, shipping, warranty, order changes and cancellations, and contact information. In `QUESTION`, a customer had bought a Roadrunner Blender about 3 weeks earlier during a clearance sale, reported a burning smell from the motor, wanted a refund and asked who would pay return shipping.

**Why it is a useful test.** The generated policy allows most returns within 30 days, yet clearance items cannot be returned and remain under warranty if defective. A correct answer has to combine the returns exception with the warranty section.